**Q: How many people and agents for a first human-agent pilot?**

Three to five people and one AI agent, working in a single collaboration space. That is the starting setup Claude Academy recommends in its course on building effective human-agent teams, meaning teams where people and agents share the work. Size is only part of the choice. The group should have a real project that its members need to complete together, so pick a small team with something to finish. Trust counts as well: teams whose members already trust each other highly work best for initial experimentation. If you are choosing between two candidate groups of similar size, the high-trust team with a shared project fits the recommendation.